**Leaving some Claude API calls out of SDK tracing in Java**

Some calls may not be worth tracing even though the rest of a Java program is traced. Because the Anthropic Java SDK turns OpenTelemetry off per client, the program can keep two clients and send those calls through the untraced one. With a tracer provider already registered globally, the first line below creates the traced client, and the second opts out by passing `false` to `openTelemetry`.

```java
var client = AnthropicOkHttpClient.fromEnv();
var quietClient = AnthropicOkHttpClient.builder().fromEnv().openTelemetry(false).build();
```